**Q: Where did the Zoom Phone skill in the Zoom plugin get its content? Was it written from scratch?**

It was built from Zoom's own developer documentation. The Zoom Phone skill belongs to the partner-built Zoom plugin, a Claude plugin for planning, building and debugging Zoom integrations, kept in the GitHub repository anthropics/knowledge-work-plugins. The skill's file `references/source-map.md` records its origin as a crawl of `https://developers.zoom.us/docs/phone/`.

That file also notes the settings used for the crawl: depth `10` and concurrency `10`, with Android excluded. So the starting point was the Phone area of Zoom's developer site, collected by a crawler with both values set to 10 and with Android left out of the run.